**Q: Planning to bring our own encryption key to an EFS workspace. Does that change the access request I send our AWS admin?**

Yes. On Claude Platform on AWS, the IAM principal that attaches a customer-managed key while setting up Enterprise Frontier Safeguards (EFS, in beta) also needs the KMS permissions for that key. Ask for them on top of the other setup permissions: the `aws-external-anthropic` actions and the STS actions `sts:GetWebIdentityToken` and `sts:TagGetWebIdentityToken`.

A customer-managed key is your own key in AWS KMS, created in the workspace's region and registered with Anthropic. It is optional, and a workspace without one uses an Anthropic-managed key. Attaching a key is permanent and turns off some features, so read the limitations before you save.